**Design note: MCP client settings for a team's Claude Code setup**

*Context.* The team uses several remote MCP (Model Context Protocol) servers and wants predictable handshakes, sign-in, and caching.

*Handshake.* Two variables touch this, and they differ in reach. `MCP_SDK_GENERATION=v1` selects compatibility mode: every MCP server stays on the earlier handshake, MCP tasks are unavailable, and MCP OAuth sign-in checks are weaker. The value is read once per process. `MCP_PROTOCOL_NEGOTIATION` is narrower. It applies on the v2 MCP client runtime outside compatibility mode and only governs whether Claude Code probes servers for protocol revision 2026-07-28. Its values are `legacy` (no probe) and `auto` (probe the server kinds that support it). When unset, Claude Code probes those kinds but can skip some servers. We reject `v1` because of its costs and choose `auto`, falling back to `legacy` if the probe has to be disabled.

*Sign-in.* For a server added with pre-configured credentials, the OAuth redirect callback port can be fixed with either `--callback-port` or `MCP_OAUTH_CALLBACK_PORT`. We use the variable.

*Caching.* The discovery cache, which holds entries for remote HTTP or SSE servers used before, is off by default unless a gradual rollout enabled it, so we set `MCP_DISCOVERY_CACHE=1`. We raise `MCP_DISCOVERY_CACHE_TTL_S` from its default of 900 seconds to 3600. Entries older than the TTL are still used at startup and refreshed in the background. Entries older than `MCP_DISCOVERY_CACHE_MAX_STALE_S` are discarded, and the TTL cannot exceed that value, 4 hours by default.

```json
{
  "env": {
    "MCP_PROTOCOL_NEGOTIATION": "auto",
    "MCP_OAUTH_CALLBACK_PORT": "8765",
    "MCP_DISCOVERY_CACHE": "1",
    "MCP_DISCOVERY_CACHE_TTL_S": "3600"
  }
}
```